**Design note: tool set for a coding agent on the Claude API with prompt caching**

**Goal.** The agent edits files, runs shell commands, keeps notes and occasionally calls one of many internal tools. We want each turn to read the same prefix from the prompt cache, which the Claude API orders as `tools`, `system`, `messages`.

**Always-loaded tools.** We load text editor, bash and memory from the start. Each of the three is a standard client tool, and none has a special interaction with prompt caching. They need no tool-specific caching logic. The ordinary rules cover them: we put `cache_control: {"type": "ephemeral"}` on the last tool in the `tools` array, which caches every definition from the first tool through that marker, and we avoid editing definitions mid-conversation, because that would invalidate the entire cache.

**Occasional tools.** The internal tools are deferred with `defer_loading` and found through the tool search tool. Deferred tools are excluded from the system-prompt prefix. A discovered tool loads as a `tool_reference` block appended inline to the conversation history, so the prefix cache survives. The rejected alternative was rewriting the `tools` array whenever a new tool became relevant, which changes the first level of the cache and everything behind it.

**Possible later addition.** If we add the code execution server tool, its container state will be tracked as its own concern. That state is independent of the prompt cache, so the caching plan above makes no assumptions about the container.